**We're a Console organization. Which role names work when filtering invites?**

For Console and API organizations, the `roles[]` filter on List Invites (`GET /v1/organizations/invites`, in the Claude API's beta organization API) accepts five values: `user`, `developer`, `billing`, `admin` and `claude_code_user`. To see invites for billing and Claude Code roles together, repeat the parameter, since the values are OR'ed:

```
GET /v1/organizations/invites?roles[]=billing&roles[]=claude_code_user
```

This list is specific to your organization type. Names such as `owner` or `primary_owner` belong to the Claude Enterprise set and aren't among the values accepted for Console and API organizations.